To get one number for "tokens left," the developer of a bike-share feedback analyzer wrote logic that tracks the organization's allowance and the workspace's allowance on the Claude API and tries to decide which one matters at the moment. It has grown fragile.

Three response headers make that choice already: `anthropic-ratelimit-tokens-limit`, `anthropic-ratelimit-tokens-remaining` and `anthropic-ratelimit-tokens-reset`. They show the values for the most restrictive limit currently in effect. If the analyzer has exceeded its workspace's per-minute token limit, for example, the headers contain that workspace limit's values. If workspace limits do not apply, they return the total tokens remaining, where total means input tokens plus output tokens.

The limit header gives the maximum tokens allowed within any rate limit period. The remaining count is rounded to the nearest thousand. The reset header gives the time of full replenishment in RFC 3339 format.